Anthropic's commerce agents guide treats agent memory as a data-handling design problem, because it holds personal data that is often regulated and the rules differ between jurisdictions. It sets out four practices. Decide which types of memories to hold, and enforce that at the write path with a validator rather than in the prompt alone. Give users a way to see, correct and delete what is stored, with deletion wired into account-deletion and data-request flows. Set a retention period. Make memory a per-deployment switch, so regions that can't take on these obligations can run without it.